# Worked example: planning a task list as an MCP App for Claude

A developer is building an MCP App, an interactive interface that appears in a Claude conversation, to show a team's open tasks. The first sketch has five features, and each needs a decision.

**1. A status filter.** Filtering or sorting data that is already displayed is handled inside the app. The sketch uses a dropdown, but menus conflict with the host container and are harder to use on mobile. The developer replaces it with segmented buttons labeled All, Open, and Done. Toggle chips or inline tabs would also keep the options visible.

**2. A "Mark complete" button.** This executes a prepared action, just as "Send" or "Save" would, so it stays in the app.

**3. Collapsible task details.** Expanding and collapsing content sections is an app interaction.

**4. A workload chart and a priority slider.** Hover states and clickable data points belong in the app, as does direct manipulation through sliders, toggles, and selections.

**5. A text box labeled "Ask about these tasks."** Here the deciding rule points the other way. An interaction that needs language understanding or produces a response from Claude goes through chat, while a direct UI action on content the app already controls is handled in the app. A question needs Claude to read and answer it, so the developer removes the box and users ask in Claude's chat input.

**What must be saved.** An MCP App starts from its HTML when it loads again. A completed task that is recorded only in the page would not be kept, so the developer stores each completion on the app's server.